Prompt cache hits in Claude's Message Batches API are provided on a best-effort basis. A hit occurs when a request reuses content already cached through `cache_control`, and a batch cannot promise one because its requests are processed asynchronously and concurrently. Typical hit rates run from 30 percent to 98 percent, and a user's traffic patterns determine where in that range the rate falls.